A contractor's data pipeline at Priya's logistics company has finished its job, and the automated identity it ran under should no longer belong to the analytics workspace. Priya wants to take it out of that one workspace with a script.

The Claude API has an endpoint for this, called Delete Service Account Workspace Member. It removes a service account from a workspace, and it is an HTTP `DELETE` on a path that names both:

```
DELETE /v1/organizations/workspaces/{workspace_id}/service_accounts/{service_account_id}
```

Priya fills in the analytics workspace's ID and the pipeline's service account ID, then authenticates with an OAuth access token carrying the `org:admin` scope, since Admin API keys are not accepted. The workspace must not be archived, or the call returns 400. The default workspace is a special case: a delete there leaves the implicit membership in place.